Verification of a cloud account link checks for one exact configuration, so the setup displayed in Anthropic's Verification Portal has to be run without changes, in the account whose ID you entered. Your attempt is kept only in the same browser, and only from a particular moment. That moment comes after the setup completes, when you click **I've granted access**.